Hana, a bookkeeper for several small restaurants, is drafting a note for her clients about where an AI assistant might let them down. She wants a short, accurate list of weak spots instead of a vague warning to be careful.

Current generative AI, the category that includes Claude, has four limits worth naming. Knowledge cutoffs mean its information may be outdated on recent matters. Hallucinations mean it can confidently invent something that sounds plausible but isn't real, such as a source. Context window size is a further constraint. Complex multi-step reasoning is the fourth area where it can fall short. Hana can list these four in her note and pair them with a habit for each client: spot-check names and contact details the assistant supplies, and notice whether it flags time-sensitive answers as possibly stale.